**Q: I have a short gap between classes. What's the hands-on part of the first lesson in Claude Academy's course on teaching AI Fluency, and how long does it take?**

The exercise in Lesson 1 is called "Mapping Your Teaching Context," and its estimated time is 10 minutes. You hold a conversation with an AI assistant, either Claude or another one you prefer, with two aims. The first is to establish your teaching context. The second is to explore how each of the four approaches to teaching the AI Fluency Framework (linear, non-linear, focused and two-loops) might work for your students. You finish by having the AI synthesize the discussion into a structured summary that you save for later conversations.